Some months ago, Lena tuned her warranty-claims agent on the Claude API and picked the cheapest configuration that passed every test case. She marked the work as finished. Since then customers have started sending different kinds of claims, newer Claude models have shipped, and her team has added odd cases seen in production to its tests.

Her earlier choice may no longer be the best one, because cost optimization on the Claude API is iterative. The result of a tuning round is a point on the Pareto frontier, the set of configurations that give the best quality for their cost. That frontier shifts for three reasons: the workload changes, new models ship, and the eval set (the scored test cases) grows to cover edge cases that production sends.

All three have happened to Lena, so she should rerun her comparison of configurations and read pass rate and cost per task together.